**Q: I have three bidders for the same part. Surely Claude for Manufacturing just writes one email with all three copied in?**

It is written to avoid exactly that. Step 9 of the `supplier-quote-request` skill calls for one email draft per supplier, addressed to that supplier only. A single email with every bidder in To or CC is ruled out because it would hand each of them the competition's names. Three bidders therefore means three separate drafts.

The RFQ (request for quote) package is not attached by the skill. It goes along as an attachment that the buyer adds, and the email names it by title and revision. The buyer then sends each email.